Verify by phone and never draft a reply: that is the handling for an email that announces new bank or remit-to details, asks for an urgent wire, or comes from a lookalike sender domain. Claude is told to put such a message in front of the business owner, in the "Needs you" bucket, instead of among replies awaiting approval. The rule comes from the triage reference of the inbox-manager skill in Anthropic's Small Business plugin, under the signal for changed payment details.